**Decision guide: choosing tools and permissions for a Managed Agents agent**

In Claude Managed Agents (beta), you decide which tools an agent has and whether each tool may run without approval. The second decision is the tool's `permission_policy`, written `permissionPolicy` in Java and PHP and `PermissionPolicy` in C# and Go. Work through these questions.

**Does the agent need this tool at all?**
Start from nothing. Set `default_config.enabled` on the agent toolset to `false` (Java and PHP: `defaultConfig.enabled`; C# and Go: `DefaultConfig.Enabled`). Then turn on only the tools that the job requires.

**Can you undo what the tool changes outside the sandbox?**
If you cannot, give the tool `always_ask`.

**Should text relayed from an end user be enough to make the tool run?**
If such text alone should not trigger it, the answer is again `always_ask`.

**Does neither concern apply?**
For most tools, the recommended policy is `auto`.

**Does the agent read untrusted input?**
Then look at which tools and credentials it holds while reading. None of its tools that write files, run commands, or change records should be on `always_allow`.

**Is it a web tool?**
Add an `allowed_domains` allowlist to each one; the name is `allowedDomains` in Java and PHP and `AllowedDomains` in C# and Go. The two tools call for different reasoning:

| Tool | What to list |
| --- | --- |
| `web_fetch` | Only the sites the agent needs |
| `web_search` | The sites you want results from |

A support agent that reads your help center, for example, would list the help center's site on `web_fetch`.